Finance at a property-management startup asks a developer where the cost of the new lease-summarizing feature will show up. They would rather not track another invoice, since the company's infrastructure spending already lands on its Google Cloud bill.

Using Claude through the company's Google Cloud project meets that wish. Charges for both Claude offerings on Google Cloud appear on the Google Cloud bill. What differs is the route:

* **Claude Models on Google Cloud (Anthropic managed)**, where Anthropic operates the Claude API, is billed through Google Cloud Marketplace.
* **Claude Models on Google Cloud (Google managed)**, where Google operates Claude models in Agent Platform, is billed by Google Cloud as Agent Platform usage.

The developer can tell finance that either choice keeps the lease summaries on the existing bill. The follow-up detail is whether to expect Marketplace billing or Agent Platform usage.